Knowing why a flagged piece of code is a vulnerability, and how to fix it, is one benefit promised over traditional static application security testing (SAST). Customization with an organization's own security requirements is another, and it appears under the heading "Adaptive Learning". Both are listed in the README of anthropics/claude-code-security-review as strengths of the Claude Code Security Reviewer, the pull request review action whose `claude-model` input defaults to `claude-opus-5-6`.